Five eval runs into tuning a Claude-powered tool that pulls action items from meeting notes, the score has wobbled up a point, down two, and up one. Each run followed a tiny edit, such as swapping "list" for "extract" in the prompt, and the developer can't tell whether anything helped.

The example approach for eval hill-climbing (iterating on a Claude app against a fixed eval) addresses this by rationing rounds. A round goes only to a change big enough to show above the eval's noise floor, the run-to-run variation in its score. A rewritten section or a new rule qualifies, and a reworded line does not.

Early rounds also vary the lever in order to find where the headroom is. For the action-item tool, that could mean one round on tool descriptions, one on the system prompt and one on `effort`.